A budget proposal was due, and the engineer behind a board-game rules assistant needed numbers. Each player question went to the Claude API together with the entire rulebook, so replies felt slow and the bill grew with every repeat of the same text. What improvement could she honestly promise?

The relevant feature was prompt caching, which caches prompts for reuse. When Anthropic released it as a beta in the Claude API on August 14, 2024, it stated the benefit as reducing costs by up to 90 percent and latency by up to 80 percent. The larger figure belonged to cost and the smaller to latency.

Both figures were upper bounds, marked "up to", so her proposal should present them as ceilings. The price of a cache read also differs by model, so no single figure holds for all models.